Tomás is building a panel-discussion app on the Zoom Video SDK. His code asks for high quality on every panelist, and the third request fails with `Errors_Wrong_Usage`.

The Video SDK permits at most two concurrent 720p streams. The HD video resolution guide in the partner-built Zoom plugin for Claude (anthropics/knowledge-work-plugins repository) stays under that limit with a counter:

```javascript
const MAX_720P_STREAMS = 2;
let current720pCount = 0;

async function subscribeToVideo(userId, preferredQuality) {
  let quality = preferredQuality;

  if (quality === VideoQuality.Video_720P) {
    if (current720pCount >= MAX_720P_STREAMS) {
      console.warn('Max 720p streams reached, using 360p');
      quality = VideoQuality.Video_360P;
    } else {
      current720pCount++;
    }
  }

  await stream.attachVideo(userId, quality);
}
```

The first two 720p requests raise the count. Later ones are downgraded to `VideoQuality.Video_360P` before `stream.attachVideo` runs, so the third panelist appears at 360p.